A Ruby program that posts a task to a Claude Managed Agents session and connects to the stream afterwards can miss whatever happened between the two calls. The cause is that a session's event stream carries nothing from before the moment it was opened. The fix is to swap the calls, so that the stream is already open when `client.beta.sessions.events.send_` delivers the message. This pattern goes by the name stream-first.

```ruby
# 1. Open the stream
stream = client.beta.sessions.events.stream_events(session.id)

# 2. Send the message
client.beta.sessions.events.send_(
  session.id,
  events: [{
    type: "user.message",
    content: [{type: "text", text: "Review the auth module"}]
  }]
)
```